**Continuing a Claude API conversation after running your own tool**

Execution of a client tool happens in your application: you read the call's `name`, `id` and `input`, then run the matching function. Delivering the outcome takes a follow-up Messages API request whose `messages` list has grown by two entries. First comes the earlier response's `content`, unmodified, under the `assistant` role. Next comes a `user` entry that answers every `tool_use` block with its own `tool_result`. The two entries look like this:

```json
[
  {
    "role": "assistant",
    "content": [
      {
        "type": "tool_use",
        "id": "toolu_01A09q90qw90lq917835lq9",
        "name": "get_weather",
        "input": { "location": "San Francisco, CA" }
      }
    ]
  },
  {
    "role": "user",
    "content": [
      {
        "type": "tool_result",
        "tool_use_id": "toolu_01A09q90qw90lq917835lq9",
        "content": "15 degrees"
      }
    ]
  }
]
```